`onMixedAudioRawDataReceived` and `onOneWayAudioRawDataReceived` are the two `IZoomVideoSDKDelegate` callbacks that deliver raw audio in the Zoom Video SDK on Linux. The first receives mixed audio as an `AudioRawData*`. The second receives per-user audio and adds an `IZoomVideoSDKUser*` parameter for the user. The Zoom plugin's Linux guide shows these signatures:

```cpp
// In IZoomVideoSDKDelegate
void onMixedAudioRawDataReceived(AudioRawData* data) override

void onOneWayAudioRawDataReceived(AudioRawData* data, IZoomVideoSDKUser* user) override
```